A dashboard for an employee-onboarding assistant charts response times and error rates. Since later turns began uploading only the new hire's latest question, the chart has been jumpy, and the developer can't tell whether the shortcut works on every turn.

The shortcut is a Claude API message thread, in which each call after a conversation's first sends only its new messages. When such a call can't go on, the whole conversation is sent again, and an SDK helper may resend it or drop the thread without any error reaching the code.

Request bytes reveal this. The developer should log the size of each request as sent, set aside each conversation's first call, and count the large requests among the rest. That count belongs beside every timing, so a slow result can be read together with how often the full conversation was uploaded.